# Code review: a script that adds a CA certificate to a tunnel

A teammate submitted this curl command for Create Tunnel Certificate, the Claude API endpoint that registers a public certificate authority (CA) certificate on a tunnel through the Tunnels API.

```bash
curl https://api.anthropic.com/v1/tunnels/$TUNNEL_ID/certificates \
    -H 'Content-Type: application/json' \
    -H "Authorization: Bearer $ANTHROPIC_API_KEY" \
    -d '{"ca_certificate_pem": "<two certificates followed by a private key>"}'
```

**Blocking: the beta header is missing.** The Tunnels API is in research preview, and its requests must send `mcp-tunnels-2026-06-22` in the `anthropic-beta` header. Please also add a comment to the script noting that the API may change without a deprecation period.

**Blocking: the body holds too much.** `ca_certificate_pem` accepts a PEM-encoded X.509 CA certificate with three constraints: exactly one certificate, no private-key material, and at most 8KB (maxLength 8192). The draft breaks the first two. Remove the key and send a single CA certificate.

**Not blocking: other headers.** Omitting `anthropic-version` and `anthropic-workspace-id` is permitted, because both are optional on this endpoint. The revision below includes `anthropic-version` anyway.

```bash
curl https://api.anthropic.com/v1/tunnels/$TUNNEL_ID/certificates \
    -H 'Content-Type: application/json' \
    -H 'anthropic-version: 2026-10-21' \
    -H 'anthropic-beta: mcp-tunnels-2026-06-22' \
    -H "Authorization: Bearer $ANTHROPIC_API_KEY" \
    -d '{"ca_certificate_pem": "ca_certificate_pem"}'
```

In the revised command, the value `"ca_certificate_pem"` stands in for the PEM text of one public CA certificate and must be replaced before the script runs. The URL and the bearer authorization in the draft were already correct.